The BAA, Anthropic's Business Associate Agreement, produces an emailed record when you accept it on Claude Models on Google Cloud (Anthropic managed). Anthropic sends it to the address entered during account setup. You can add one more address in the same domain, but only before accepting, and not at all if the setup address uses a public email provider. When any workspace has a customer-managed encryption key, the email might not be sent, so download the BAA from the **HIPAA compliance** card.